**Q: I found SEP-2577 while reading about the Model Context Protocol. It's marked "Final", so can I treat it as the rulebook for my implementation?**

No. SEP-2577, titled "Deprecate Roots, Sampling, and Logging", is a Standards Track proposal for the Model Context Protocol (MCP). Kurtis Van Gent created it on 2026-04-14 and is listed as both author and sponsor. It has reached Final status, and it is now kept as a historical record of the design as it was accepted. Changes made to the protocol after finalization do not show up in it. Read SEP-2577 to learn what was accepted and why, and take your authoritative requirements from the current MCP specification and its changelog.